**Q: After the operations file is saved, how does the clinical trial protocol skill record that Step 4 is done?**

It updates `waypoints/02_protocol_metadata.json`. Anthropic's clinical trial protocol skill has Claude make five changes there once `waypoints/04_protocol_operations.md` is written. Claude sets `step_4_status` to "completed" and extends the `sections_completed` array, where the instruction names sections 9, 10, 11 and 12. It changes `protocol_status` to "sections_complete", which signals that final concatenation is still pending. It adds a `waypoint_files` object tracking all the protocol section files, and it updates the notes. The two status fields then read:

```json
{
  "protocol_status": "sections_complete",
  "step_4_status": "completed"
}
```